Organization-wide sharing takes effect at the moment work moves from standalone Claude Design to Claude. With the setting off during the move, what moves is shared only with its owner and the people added by name, and switching the setting on later doesn't share it. With the setting on during the move, a shared design system stays shared after the setting is turned off, until someone who manages it stops sharing it.